`client.beta.agents.create()` and `client.beta.sessions.create()` are the two Python calls that set up a Claude Managed Agents (beta) run. The first defines the agent with a name, a model and tools; `agent_toolset_20260401` is the toolset of built-in tools. The second starts a session from the agent's ID and version plus the ID of an existing `environment`.

```python
agent = client.beta.agents.create(
    name="Task Runner",
    model="claude-opus-5-6",
    tools=[{"type": "agent_toolset_20260401"}],
)

session = client.beta.sessions.create(
    agent={"type": "agent", "id": agent.id, "version": agent.version},
    environment_id=environment.id,
)
```